A freelance financial writer who drafts her weekly newsletter with Claude wants to know whether there is a ready-made way to bring current investment and market material into that work. She would prefer something she can add directly instead of building it herself.

The Claude marketplace lists an option that fits her question: the Morningstar connector. Its listing is at claude.com/marketplace/plugins/morningstar-connector, and its tagline is "Up-to-date investment and market insights." That tagline is the listing's own summary of what the connector offers, and it matches her interest in recent information.

To get it, she opens the marketplace page and selects "Add to Claude," a link that opens in a new tab.